**Sent a garbage string as the organization ID to the Compliance API settings endpoint and expected a 400. Got a 404. Bug?**

That is intended. `GET /v1/compliance/organizations/{organization_id}/settings` answers with a 404 `not_found_error` in three cases: the `organization_id` is not a valid UUID, it is not one of the organizations your key covers, or the settings endpoint is not enabled for your parent organization. The message looks like this:

```text
organization `91012d09-e48b-438e-a489-1bebfd8fa6f9` not found in this organization's hierarchy
```

The endpoint deliberately returns the same body in all three cases, so a 404 never reveals whether an organization exists. Your client therefore cannot tell a malformed ID from an uncovered organization or a disabled endpoint by reading the response.